Changes a person makes by hand reveal their preferences, so they are useful for sections still to be written. When a user modifies a shared draft directly and then asks Claude to read it, the instruction is for Claude to note what was altered and carry that forward to later parts of the document. This guidance appears under the Iterative Refinement step in Stage 2 of the doc-coauthoring skill, which Anthropic publishes in its anthropics/skills GitHub repository.